# Worked example: finding the scope for a new office on Zoom Phone

Suppose a developer is writing an integration that sets up Zoom Phone for a new office and wants to know which classic OAuth scope (a named permission) goes with each step. The classic scopes reference in the oauth skill of the Zoom plugin, kept at `partner-built/zoom-plugin` in anthropics/knowledge-work-plugins, lists the associated APIs per scope, so each step can be looked up by API name.

1. **The site.** "Create a phone site" is listed under `phone:write:admin`, together with the APIs that update or delete sites and site settings.
2. **Shared spaces.** The same scope has "Add a common area", "Update common area pin code" and "Generate activation codes for common areas". For Zoom Rooms under a Zoom Phone license, it includes "Assign calling plans to a Zoom Room".
3. **Numbers.** "Create phone numbers", "Activate phone numbers" and "Assign phone numbers" are admin entries, as are the update and delete APIs. BYOC numbers, peering numbers and assignment of a number to an SMS campaign are on this list too.
4. **Emergency data.** The developer finds "Add an emergency address" and "Batch add emergency service locations" there. Later corrections would use "Update emergency service location", "Delete an emergency location" or "Delete an emergency address".
5. **Calling rules.** "Update site level outbound calling countries or regions" and "Update site level outbound calling exception rule" apply to the office itself, and matching APIs exist at the account, common area and user levels. For unwanted calls, the list offers "Create a blocked list", the account's inbound block rules and "Mark a phone number as blocked for all extensions".

All five steps resolve to `phone:write:admin`.